Agents with the default toolset can lose every turn to failure on a self-hosted Claude Managed Agents server when one precondition for web tools is missed. That happens if the server uses a model gateway and the gateway rejects the web tool definitions. To avoid it, get the gateway owner's confirmation, ahead of enabling the tools, that both `web_search` and `web_fetch` definitions are forwarded unmodified to a provider that runs them.